**Q: Diffs from Claude Fable 5 keep arriving with extra helpers, defensive checks and compatibility layers. Wording to stop that without lowering effort?**

At higher effort settings, Claude Fable 5 can tidy or refactor without being asked, and a scope instruction prevents it. Tell it to add no features, refactors or abstractions beyond the task, to ignore hypothetical future requirements, and to do the simplest thing that works well. For the defensive code and compatibility layers, add lines such as these:

```text
Don't add error handling, fallbacks, or validation for scenarios that cannot happen. Trust internal code and framework guarantees. Only validate at system boundaries (user input, external APIs). Don't use feature flags or backwards-compatibility shims when you can just change the code.
```

Validation still belongs wherever user input or external APIs enter the system.